Productive appears on the Claude marketplace at claude.com/marketplace/plugins/productive-io. The entry is a connector, meaning a link between Claude and a user's Productive workspace. Its one-line summary reads: "Run projects, tasks, time tracking, budgets, and invoicing in your Productive workspace, straight from chat." The page includes an "Add to Claude" button.